Enterprise Frontier Safeguards zero data retention (EFS ZDR) could be offered to eligible customers in public beta on four platforms as of Anthropic's December 17, 2026 announcement: the native Claude Platform, Claude Platform on AWS, Amazon Bedrock, and Claude on Google Cloud. Anthropic described support for Microsoft Foundry as coming soon. EFS can also be deployed through consulting partners like Accenture, KPMG, and PwC.